**Q: When Claude asks me to choose between options in the VS Code chat panel, can I see what each one looks like? And can I look back at what I picked?**

Yes to both, as of Claude Code 2.1.286 (September 30, 2026). That release added option previews to question cards, the cards on which Claude asks you something, in the VS Code extension's chat panel. The highlighted choice's mockup or snippet showed beside or under the options.

It also added Claude's questions and your answers to the conversation itself. After you answered a question card, a Questions row showed each question together with your picks, so your choices stayed visible in the conversation.